**Q: NetSuite shop here. Which calls does the tax skill make?**

One for each path. The tax-season-organizer skill in Anthropic's Small Business plugin pulls the profit and loss report (P&L) through `ns_runReport` for the quarterly path. For the year-end path it pulls vendor bill payments by payee through `ns_runCustomSuiteQL`.

The fields are the same as on the skill's QuickBooks path. For the quarterly estimate that means total income, total expenses and net profit. For year-end it means details such as vendor name, total payments for the year, and payment dates and amounts. NetSuite vendor records carry a tax-ID field, and the skill treats it as the W-9 signal, its indicator of whether a W-9 is on file.